A hard-coded timer decides when a conference app collects its tagged talk abstracts. The developer sends all abstracts to Claude as one group, sleeps for a guessed interval, and then asks for the output, hoping that the work is done.

The guess can be replaced with a real signal. A Message Batch, the Claude API's unit of batch processing, has a `processing_status` field, and the value `'ended'` indicates that the batch has been processed. From that point, the Anthropic TypeScript SDK gives access to the output through `client.messages.batches.results()`, which takes the batch's ID. With `batch` holding the batch's current state:

```typescript
if (batch.processing_status === "ended") {
  const results = await client.messages.batches.results(batch.id);
  for await (const entry of results) {
    if (entry.result.type === "succeeded") {
      console.log(entry.result.message.content);
    }
  }
}
```

The status describes the batch as a whole, so each entry's `result.type` is still checked before its message is read.